**Productised calls itself an inbound tool. So nothing for outbound?**

It does list outbound tools. Although its tagline in the Claude marketplace is "AI-Powered Inbound for Claude", the Productised plugin includes three tools with "outbound" in their names: `enable_outbound_personalisation`, `generate_outbound_url` and `generate_outbound_urls_from_csv`. Note the British spelling "personalisation" in the first name. The second name refers to a single URL, while the third refers to multiple URLs and a CSV. The marketplace listing names these tools without describing their inputs or behaviour, so details such as the expected CSV columns are not given there.